**Should I put a mutex around my Claude client?**

*Being cautious, I wrapped every `anthropic.messages.create` call in a global lock, because several Ruby threads use the same client. Overkill?*

For the client itself, yes. `Anthropic::Client` instances in the Anthropic Ruby SDK are threadsafe, so threads can share one without your lock.

Two limits remain. First, forking is a different matter from threading: a client is fork-safe only when none of its HTTP requests are in flight, so let outstanding requests finish before the process forks. Second, the guarantee belongs to the client class. Unless otherwise specified, the SDK's other classes have no locks protecting their underlying data structure. If your threads share and modify another SDK object, that is the place where your own lock is useful.